**Which Claude reporting endpoints want a beta header?**

Organization-level usage and cost can come from an older or a newer pair of endpoints. The older pair, `/v1/organizations/usage_report/messages` and `/v1/organizations/cost_report`, works without any beta header but is unavailable to Claude Enterprise organizations. It is the legacy Usage and Cost API. The newer pair is the migration target and serves both Claude Console and Claude Enterprise organizations. Called the Usage and Cost Analytics API, it is in beta, so every call has to include `anthropic-beta: analytics-usage-cost-2026-08-24`.